**True or false: manual extended thinking in Claude API tool loops**

Manual extended thinking is the legacy mode set with `thinking: {"type": "enabled", "budget_tokens": N}`. Claude 4.7 and later models reject it with a 400 error, so these statements concern earlier models. Decide on each one before reading the answer.

**1. Interleaved thinking means that Claude can think only before its first tool call.**
False. It means that Claude can think between tool calls, so each tool result can be reasoned about before the next step is taken.

**2. A request with `max_tokens` of 16000 and `budget_tokens` of 20000 can be valid.**
True, but only with interleaved thinking. In that case the budget spans every thinking block in one assistant turn, and a turn means the whole tool-use loop. In a request that does not interleave, `budget_tokens` has to stay below `max_tokens`, which leaves room for the response.

**3. Claude Opus 4.6 interleaves under either thinking mode.**
False. The model supports adaptive thinking and manual extended thinking, yet it interleaves only under adaptive thinking (`thinking: {"type": "adaptive"}`). It follows that a manual `budget_tokens` value on Claude Opus 4.6 must be less than `max_tokens`.

**4. Under manual extended thinking, leaving out `tool_choice` is allowed.**
True. The default is `{"type": "auto"}`, one of the two supported values.

**5. Under manual extended thinking, the caller can force Claude to use a tool.**
False. Besides `{"type": "auto"}`, the sole supported value is `{"type": "none"}`, and neither one forces a call.